The 16,384-token setting in Anthropic's output-cap benchmark, an internal set of about 130 repository tasks with a limit on tokens per agent turn, separated two models sharply. Claude Fable 5.2 at `high` effort solved 19.5% and 21.1% of tasks in two runs. Claude Opus 5.5 at `medium` effort solved 58.2% and 57.0%, an average of 57.6%. One caution applies when setting these side by side: different versions of the benchmark's grading code scored the two models.